**A mode request rejects with invalid params**

If an MCP App view is running in Claude and its request to change display mode ends in a rejected promise with an invalid params error, look at the value it requested. A mode outside `inline`, `fullscreen`, and `pip`, the ones the MCP Apps SDK defines, triggers that error, and `sidebar` is one such mistake. A refusal by Claude looks different: the promise resolves and returns the view's existing mode. The call involved in both outcomes is `requestDisplayMode`, made from the view's script.